**Controlling claude.ai integrations for staff who code in the desktop app**

An IT lead, Kwame, supports analysts who use Claude Code through the Claude desktop app, some on their own machines and some over SSH. He needs to know which switches affect the outside tools these sessions get from claude.ai.

Those tools belong to claude.ai connectors, which are MCP servers connected through claude.ai. In the desktop app's local and SSH sessions, the desktop app delivers connectors to Claude Code in-process, so Claude Code doesn't fetch them itself.

Kwame has two governing controls. To remove particular tools, his organization marks them `blocked` in its connector tool controls. To turn connectors off, he sets `disableClaudeAiConnectors` to `true` in the managed settings that reach the session. In these sessions that setting applies only from managed settings and requires Claude Desktop v6.6395.0 or later. Some connectors that Anthropic adds with no sign-in, such as Claude Docs, stay on.